Commit `3744400` in the archived riv2025-long-horizon-coding-agent-demo repository contains the prompt changes that enforce the rule "wait for CDK deploy before writing handlers", known as the CDK-first deployment flow (CDK is the AWS tool the project uses for infrastructure). The repository's ONBOARDING.md guide marked this flow as not yet validated, since no live run had tested it as of 2026-02-20. It said the changes looked right but might have edge cases, and it advised watching the next live run closely for SSM (Parameter Store) polling activity in CloudWatch.